**Synchronized marketplaces: no uploads, no API deletes**

A synchronized marketplace in Claude Enterprise is a plugin container whose source is `github`, `gitlab` or `public_git`, so its plugins come from a connected Git repository. Nothing can be uploaded to it, and the Plugins API cannot delete the plugins it holds. The reason is that the next synchronization would undo either change. To add, update or remove a plugin there, change the repository instead.